**Questions and answers: when a Claude connector's tool call fails**

*Claude shows "Unexpected error while invoking tool" and a tool name. Is my MCP server unreachable?*

No. The message appears when the connector is listed as connected and signed in but one tool call fails. Claude's request got through to your MCP server, and your server returned an error result for it.

*Where is the `ofid_` reference ID for this error?*

There isn't one. A failed tool call isn't a connection failure, so no `ofid_` value is attached to it.

*What should I try first?*

Take Claude out of the path. Run the identical tool call against your server in MCP Inspector (https://modelcontextprotocol.io/docs/tools/inspector) and compare what comes back with the error Claude reports.

*What do I look for in my logs?*

Find the tool handler's error at the moment the call failed. Also establish the scope: whether all users of your connector hit the failure or only one account does.

*Both checks came up empty. What goes in my report?*

Report the problem to Anthropic with the name of the tool and the time of the failure.

*When does a report include the `ofid_` ID?*

That applies to a failed connection. If the OAuth flow finishes on your side, meaning your logs show the token was issued, and the connector still won't connect in Claude, open a GitHub issue at https://github.com/anthropics/claude-ai-mcp/issues. Include the `ofid_` reference ID, copied from the error URL, along with the timestamps from your server's OAuth logs.